**Q: I leave `limit` off when listing Managed Agents session threads on Bedrock, since I assume the default page size is a constant I can rely on. What's the number?**

There isn't a constant to rely on. For List Session Threads in the beta Managed Agents API on Amazon Bedrock (`GET /anthropic/v1/sessions/{session_id}/threads`), the default page size is not fixed. The `limit` query parameter is optional, but if your code depends on a known page size, send it explicitly.

It sets the maximum number of results per page and accepts an integer from 1 to 1000. For example, this path asks for at most 100 threads per page:

```
/anthropic/v1/sessions/$SESSION_ID/threads?limit=100
```

Because `limit` is a maximum, check for `next_page` in the response to learn whether more threads remain.